A product architect has customer information spread across chat threads, call recordings and activity logs, and she wonders whether one assistant can make sense of all of it. Ambral, a YC W25 startup doing AI-powered account management, split the job up. As Anthropic's November 2025 article on YC startups describes, CTO Jack Stettner built Ambral's core research engine with the Claude Agent SDK around Claude sub-agents, each assigned one kind of data. In his words, "for every type of data we have a dedicated sub-agent which is an expert in understanding that data." The sub-agents retrieve and reason across usage data, Slack messages, meeting transcripts and product interactions. The same engine stands behind both ways the product is used: users chatting with the system, and the automations that Ambral builds for customers.